The administrator of a legal department's matter platform is asked by the general counsel to look back over past activity on the department's workspaces and its contract register. She would like to go through that history with Claude. The platform is HighQ, and the HighQ plugin for Claude covers this: its marketplace listing says administrators can review audit history across HighQ sites and iSheets. Two tools in the plugin handle audit events:

- `list_system_audit_events`
- `list_isheet_audit_events`

The listing describes audit review as something for administrators. Like all access through the HighQ plugin, it is read-only and, according to the listing, always follows the user's existing HighQ permissions, so she reviews the audit history her HighQ permissions already let her see.